**Q: Why would Gradle or Maven have trouble with a sandbox proxy when curl just works? I assumed everything reads HTTPS_PROXY.**

The JVM does not read it. It ignores both `HTTPS_PROXY` and `NO_PROXY`, chooses its proxy from the `https.proxyHost` system properties, and has no environment variable for proxy credentials, which can only be supplied through `java.net.Authenticator`. Anthropic Sandbox Runtime (srt) filters network traffic through proxies on the host, so on macOS and Linux it has to handle JVM-based tools such as Bazel's gRPC remote cache, Gradle and Maven specially. Left alone, these tools would either dial the target directly and fail, or reach the proxy without its token and get a 407. srt closes that gap by injecting a small Java agent.